**Which group an account falls into in Claude Approvals**

A user account driven by a script or an agent, called a machine user, is grouped with people in Claude Approvals. The people list item `humans` in `.claude/approvals.yml` covers it, along with pull request authors. The `claude` account that Claude's cloud sessions commit as is left out of `humans`. GitHub Apps and bots, among them `github-actions` and Claude's apps, belong to `bots`. To include both groups, write `everyone` by itself without brackets, as in `from: everyone`. To name no account at all, use `nobody`, which must stand alone and is accepted only under the `findings` key.